A pull request at a solar-installation company adds a second bucket to the Terraform folder that already defines the first. The first one holds the safety data for a site-survey summarizer on the Claude API, and the new one is meant for a warranty-claims helper. The reviewer asks two things: can both live in one AWS account, and can they share the folder?

These buckets are customer-owned storage for Enterprise Frontier Safeguards (EFS), the beta in which Anthropic writes encrypted Sealed Safety Data to storage that you own. Connecting more than one bucket in the same AWS account is supported. Sharing the folder isn't: each bucket needs its own Terraform folder or, for teams that use CloudFormation, its own stack.

The author moves the second bucket into a new folder, connects it, and selects it for the warranty workspace in the Claude Console.